Effort is the first thing to adjust when Claude Opus 4.7 reasons shallowly on a complex problem: raise it, and do not try to prompt around the issue. The parameter controls token spending and is set as `output_config.effort` in the Messages API. When latency forces effort to stay low, add targeted guidance, as this Python SDK request does:

```python
import anthropic

client = anthropic.Anthropic()

response = client.messages.create(
    model="claude-opus-4-7",
    max_tokens=4096,
    messages=[
        {
            "role": "user",
            "content": "This task involves multistep reasoning. Think carefully before responding. Plan the order of these dependent build steps.",
        }
    ],
    output_config={"effort": "low"},
)
```